**Questions and Answers: Cashfree on the Claude Marketplace**

*What is the Cashfree listing?*
It is the Claude marketplace page for a connector between Claude and Cashfree. The listing says that, once the two are connected, users can manage their payments ecosystem through natural conversation.

*Where is it found, and how is it labeled?*
The address is claude.com/marketplace/plugins/cashfree. The page carries the name Cashfree and the tagline "Your All in One AI Assistant."

*Which tools deal with payment links?*
Four of the connector's listed tools have payment links in their names. They are `create_payment_link`, `cancel_payment_link`, `fetch_payment_link_details` and `get_orders_for_a_payment_link`. Going by those names, they cover creating a link, canceling a link, retrieving a link's details and retrieving the orders associated with a link.

*Does the Cashfree connector list anything related to simulations?*
One tool refers to them, and its name is `fetch_simulation`.

*Is there a tool that concerns trial credits?*
The tool list includes `get_merchant_free_trial_credits`, whose name refers to a merchant's free trial credits.

*Which listed tools start with "fetch" rather than "get"?*
Two of them do. One is the payment link tool `fetch_payment_link_details`, and the other is `fetch_simulation`. By contrast, the tool for the orders tied to a payment link uses the other verb and is named `get_orders_for_a_payment_link`.